No code had shipped in two weeks, yet the live agent of a fitness coaching app began producing workout plans in a new layout. The cause turned out to be a data scientist in the same workspace, who had uploaded an experimental revision of the plan-writing instructions that afternoon.

Those instructions are an Agent Skill, a directory containing `SKILL.md` and any bundled files, uploaded through the Skills API on Claude Platform. The app's production requests named the Skill but left out `version`. A request that omits `version` uses the latest version, which means a new version uploaded by anyone in the workspace immediately changes what production agents run.

The fix is to pin. The developer sets `version` to a specific version of the Skill in every production request, so later uploads reach customers only when the team deliberately changes that value.